The customer definitely exists, since Noor signed them for a training contract last spring. Still, when she asks about the account in her team's channel, Claude Tag can't find the record. Claude Tag is Claude added to a channel as @Claude, answering from the customer relationship management (CRM) system connected there.

The thing to check is whether the CRM is correctly connected to the channel. Noor first sends this message:

```
@Claude what can you access from this channel?
```

Then she asks her admin to check the channel's CRM connection. The admin is the person to involve because Claude Tag sees only the CRM data visible to the login that the admin connected, and a missing customer may lie outside what that login can see.